**We have the same validation logic pasted in four places. I'd love Claude Fable 5.2 to tidy that sort of thing up as it goes. How, and what will it cost me?**

Tell the model the code belongs to it, with this sentence in your prompt:

```text
You are the owner and long-term maintainer of this codebase, and its design is up to you.
```

It makes Claude Fable 5.2 much more likely to merge duplicates into one shared function. Anthropic's tests on small coding tasks found consolidation in about 75 percent of runs with the sentence, compared with under 10 percent without it.

There are two costs. Output tokens went up by about 70 to 80 percent, and the model also made changes that nobody had requested.